An automatic offline-access sign-in after `invalid_grant` is a pitfall for apps that keep Sign in with Claude (beta) tokens on each device. Offline access lets an app keep its access, and signing in again with it is the right fix for this refresh error. The trouble is who begins it. The sign-in ends the user's tokens on their other devices, so the app should treat the user as signed out and let them start it.